**I can't figure out how to use something in MCP. I'll just open a GitHub issue with my question, since that's where people ask, right?**

Please don't. The Model Context Protocol (MCP) project asks that usage questions not be posted in its GitHub repositories. It did take them there once, and it stopped because of spam.

Issues are for reporting problems: a bug, typo or unclear text in the specification or docs goes to the specification repository, and a problem with an SDK or tool goes to that project's repository. If your goal is to build with MCP, the starting points are the server and client guides, the SDK list and the MCP Registry.